The organizer of a fishing tournament publishes daily recaps written by Claude. Her Python script talks to the Claude API without the Anthropic SDK, and she was about to format a trace header by hand so the request would join her script's trace.

OpenTelemetry has a class for that job. `TraceContextTextMapPropagator`, imported from `opentelemetry.trace.propagation.tracecontext`, propagates trace context to the Claude API when the SDK is not in use. Its `inject` method writes a `traceparent` header for the active span, meaning the operation currently being recorded, into a headers dict:

```python
import os

from opentelemetry import trace
from opentelemetry.trace.propagation.tracecontext import TraceContextTextMapPropagator

tracer = trace.get_tracer("my-service")

with tracer.start_as_current_span("daily_recap"):
    headers = {
        "x-api-key": os.environ["ANTHROPIC_API_KEY"],
        "anthropic-version": "2026-10-21",
        "content-type": "application/json",
    }
    TraceContextTextMapPropagator().inject(headers)
```

She then sends the recap request with that `headers` dict. Because the value describes the active span, `inject` is called inside the `daily_recap` block.